**Q: I'm fairly new to Claude Code, and I like it when Claude checks in with a question or shows me a plan. Would I lose anything by turning on the setting that skips permission prompts?**

You would lose exactly that. The setting is `permissions.denyInsteadOfPrompting`. Its main job is to deny a tool call that would have waited for your approval so that the turn continues, which makes unattended sessions stop less often. Turning it on also takes away Claude's question and plan tools. For that reason, Anthropic advises leaving it off when you want Claude to ask. Since you value those questions and plans, keep `permissions.denyInsteadOfPrompting` off for the Claude Code sessions where you want them.